`OfType<ContactInfo>()` is the filter that picks typed results out of a structured outputs response in the Claude C# SDK. After `client.Messages.Create<ContactInfo>()`, the SDK parses each text block of Claude's JSON reply back into your type, and `block.Parsed()` returns that value. `FirstOrDefault()` combined with the `is { }` pattern binds the first match, and the body runs only when one exists.

```csharp
if (response.Content.Select(block => block.Parsed()).OfType<ContactInfo>().FirstOrDefault() is { } contact)
{
    Console.WriteLine(contact);
}
```